Two questions deserve an answer before a team takes the Claude Managed Agents service in-house. Can the team operate and secure a server, a database, and sandboxes, and install every release on its own? And does it depend on a feature that only Anthropic's hosted service provides? Some features are in that group, so the differences need checking ahead of the decision. The operating work and the missing features are the costs of self-hosted Claude Managed Agents.